A live product listing is meant to change only once the operator, a member of the business's staff, has approved the edit. To keep that order, the merchant agent in Anthropic's anthropics/commerce-agents repository follows three steps for listing content: read the record, write out in full whatever is weak or missing, and hold the result as a staged proposal. Those steps are the opening instruction to Claude in the catalog-listings skill, and the tool named for the last one is `stage_listing_update`.